A financial advisory firm that wants custom workflows can build them on the very client data its advisors rely on day to day. The firm's internal tools and AI agents can be linked to that client intelligence as well. These options are offered by Zocks, an AI assistant for advisors, whose Claude Marketplace listing describes them under the heading "Build on it."